**How to render the preview in a data-explorer playground**

The data-explorer template belongs to the playground skill of the Playground plugin for Claude Code. A playground is a self-contained HTML page with controls, a live preview and a copyable prompt. These steps follow the template's approach to the preview.

1. **Place the output.** The controls stay in a panel on the left. The formatted output goes on the right, above the prompt output area that holds the "Copy Prompt" button. That output is either syntax-highlighted code or a visual diagram.

2. **For code, color each token type.** Wrap tokens in `<span>` tags that carry color classes. The template's example does this for SQL:

```javascript
function renderPreview() {
  const el = document.getElementById('preview');
  // Color-code by token type
  el.innerHTML = sql
    .replace(/\b(SELECT|FROM|WHERE|JOIN|ON|GROUP BY|ORDER BY|LIMIT)\b/g, '<span class="kw">$1</span>')
    .replace(/\b(users|orders|products)\b/g, '<span class="tbl">$1</span>')
    .replace(/'[^']*'/g, '<span class="str">$&</span>');
}
```

The function finds the `preview` element and assigns its `innerHTML` from three chained regex replacements. The first marks eight keywords (SELECT, FROM, WHERE, JOIN, ON, GROUP BY, ORDER BY and LIMIT) with class `kw`. The second gives the table names `users`, `orders` and `products` class `tbl`. The third matches single-quoted string literals and wraps them in class `str`.

3. **For a pipeline, draw a flow diagram.** When the playground is pipeline-style, the template says to render a flow diagram that runs either horizontally or vertically. The diagram is built from positioned divs joined by arrow connectors.